Before leaving for the day, a developer at a board-game publisher wants proof that 5,000 rulebook translation requests are well formed. The plan is to submit them all in bulk and treat an accepted submission as a pass.

With the Message Batches API, acceptance does not prove that. Each request carries a `params` object of standard Messages API parameters, and the API validates those objects asynchronously. Validation errors come back only once processing of the entire batch has ended, so a mistake in the request-building code stays hidden until then.

The safer routine is to take one request's `params` and send it through the regular Messages API first to verify its shape, then create the batch. The developer should also leave out parameters that batches reject with a validation error, including `stream: true`, `speed` and `fallbacks`.